A `TeammateIdle` hook in Claude Code runs just before an agent team teammate goes idle, so it can serve as a quality gate. The script below looks for a build artifact at `./dist/output.js`. If the file is absent, it writes a message to stderr and exits with code 2, so the teammate gets the message as feedback and carries on working. If the file exists, it exits with code 0 and allows the teammate to go idle.

```bash
#!/bin/bash

if [ ! -f "./dist/output.js" ]; then
  echo "Build artifact missing. Run the build before stopping." >&2
  exit 2
fi

exit 0
```